**`BetaManagedAgentsInjectionLocationResponse`**

`BetaManagedAgentsInjectionLocationResponse` is an object in the beta Claude API for Managed Agents vault credentials. It reports where in the outbound request the credential's secret value is substituted for its placeholder. The boolean `body` says whether the placeholder is substituted in the request body. The boolean `header` says whether it is substituted in request header values.

```
body: boolean
header: boolean
```